**Should `file_id` be the filename I uploaded, like `"report.pdf"`?**

No. In the Anthropic Ruby SDK, `file_id` takes the `id` of the object that `client.files.upload` returned from the Claude Files API. It sits inside the content block's `source` hash, and that hash has its own `type`, set to `"file"`:

```ruby
require "pathname"

file = client.files.upload(
  file: Anthropic::FilePart.new(Pathname("report.pdf"), content_type: "application/pdf")
)

block = { type: "document", source: { type: "file", file_id: file.id } }
```

The outer `type` describes the block (`"document"` here, `"image"` for a picture), while the inner one says that the source is an uploaded file. Put `block` in a user message's `content` array when calling `client.messages.create`. This works without a beta header on SDK 1.64.0 or later.